**List Plugins gives me a 400 for one `organization_id` and a 404 for another. What's the difference?**

On the Claude API's `GET /v1/organizations/plugins`, a 400 points to the format of the value: `organization_id` was neither an organization UUID nor an ID prefixed `org_`.

A 404 concerns the organization itself. With a `read:org_audit` or `read:compliance_org_data` key created for all of a parent's linked organizations, you get a 404 when the organization isn't a child of that key's parent, or when the Plugins API isn't available there. The API is for Claude Enterprise organizations only, excluding Claude Platform (Claude Console) organizations and those with HIPAA readiness enabled. Any other key gets a 404 for passing an organization ID besides its own.